When a lookup fails, the developer of a parking-garage app wants the short explanation from the Claude API rather than a whole error object. His workaround saves the failure output to a file and picks through it with `grep`.

The `ant` CLI shapes errors the same way it shapes successful responses. Where `--transform` extracts fields from a success, `--transform-error` extracts them from an error. A deliberately wrong agent ID on a Claude Managed Agents (beta) command shows the effect:

```sh
ant beta:agents retrieve --agent-id bogus --transform-error error.message -r
```

The path `error.message` pulls out only the error message. The method, URL and status of the failed request go to stderr. Where the message itself lands depends on the version: from `ant` 2.17.0 it goes to stderr as well, and before that it went to stdout.